A support engineer for a virtual careers fair keeps getting the same ticket: "My message didn't send." The app logs one generic failure, so she can't tell attendees what went wrong.

Errors from chat calls in the Zoom Video SDK for Web, such as `chatClient.sendToAll()`, can be told apart by switching on `error.type`. The chat guide in the partner-built Zoom plugin (anthropics/knowledge-work-plugins repository) shows three values. `IMPROPER_MEETING_STATE` means the user is not in a session. `INSUFFICIENT_PRIVILEGES` means chat is disabled or the user lacks permission. `INVALID_PARAMETERS` means the message or the receiver is invalid.

```javascript
try {
  await chatClient.sendToAll('Hello');
} catch (error) {
  switch (error.type) {
    case 'IMPROPER_MEETING_STATE':
      // Not in a session
      break;
    case 'INSUFFICIENT_PRIVILEGES':
      // Chat disabled or no permission
      break;
    case 'INVALID_PARAMETERS':
      // Invalid message or receiver
      break;
  }
}
```

Her team can put a distinct log line or on-screen notice in each case.